**Q: If I like the price the ARAG Spain connector gives me in Claude, I can just buy the policy right there in the chat, can't I?**

You can't. The ARAG Spain connector for Claude does not issue policies or collect payments, and it does not submit applications or leads. Managing claims and confirming insurance acceptance are also outside what it does. The annual price it can request for ARAG Home Rental is indicative. When you want to learn more or continue the purchase process, the connector gives you approved ARAG Direct Sales contact details and opening hours, so the next step happens with ARAG Direct Sales.